Say your organization wants Claude API spans from every workspace but one sent to its observability platform, with future workspaces included. That calls for **All except**, with the unwanted workspace chosen. To cover only a fixed list, use **Selected**. To cover the whole organization, including the Default Workspace and workspaces that don't exist yet, use **All**. These choices make up the **Workspaces** setting of an OpenTelemetry destination, which receives spans only from workspaces it covers.